A localization tool that translates video-game dialogue with Claude Fable 5.2 fails its setup test in an unexpected place: the request that was supposed to be the untouched baseline. The developer assumes the test script is faulty.

The result is real information. The `drop_block_probe.py` self-test replays a freshly minted `thinking` block without edits and expects `input_transformations: []`, because preserved thinking accepts a block whose preceding system prompt, tools and messages are unchanged. A drop on this honest replay means something in the probe's path is already editing the history, such as a proxy, an SDK middleware or a serializer.

The right move is to stop, just as for a `NOT WIRED` result. That component is finding number one: the first prefix break, meaning an edit to already-sent content that invalidates later reasoning. Both replay responses get recorded in the team's report.